`thread_continue_in_flight` is returned with HTTP status 400 by the Claude Messages API (`POST /v1/messages`) when another request is still continuing from the same `previous_message_id`, the field that names the Thread response being continued. One option is to wait for that request to complete and continue from its response `id`. The other is to replay the full conversation with this setting:

```
thread: {"type": "create"}
```